# Decision guide: improving a single agent during upkeep

This guide follows the upkeep step of Anthropic's single-agent-loop-kit, which covers an agent that runs one loop, loads skills and tools on demand, and receives additions from many teams.

**The agent's behaviour is off. Should a sentence be added to the system prompt?**
Rarely, according to the kit. Its default for the system prompt is to delete. The usual remedy is a clearer skill or a better tool result.

**A skill or a tool description needs tuning. What does that?**
`/claude-api hillclimb` iterates on a skill or tool description against the eval, the scored test used to compare the system before and after a change. If several candidates need work, hand them over separately: the kit advises one target at a time.

**Token use looks worth reducing. Is now the time?**
That depends on whether the design is still changing. `/claude-api cost-optimize` profiles where the tokens go and proposes savings one change at a time, and the kit says to run it once the design has stopped moving. While tuning is still under way, cost trimming waits.

**Whose work is the fix?**
The kit's ownership model divides it by what is being touched.

- A system prompt edit, the shared end-to-end eval and the review of anything new belong to one small central team.
- Skills and tools belong to the domain team that owns them. That team names a responsible person and ships an eval with each skill.

**Can something new ship without the shared eval?**
No. Under the kit's rules, nothing new ships without a run of the shared eval.